To mask, enrich, normalize, and route Claude audit activity next to other observability and security data, a team can bring it into Cribl Stream. The Cribl integration reads from the Claude Compliance API over HTTPS and works with Claude Platform as well as Claude Enterprise. Administrative actions, file uploads, chat interactions, and authentication are among the user activities it collects, though conversation content itself is unavailable through the API for Claude Platform.